# Install problems with the Claude Platform on AWS SDK client, by symptom

The platform-specific client, currently in beta, takes care of SigV4 (AWS Signature Version 4) signing, region-based base URL construction and the `anthropic-workspace-id` header. The entries below cover Python, Java, Ruby, TypeScript and PHP.

**Python: `externally-managed-environment`.** This PEP 668 error can appear with Homebrew Python on macOS or another externally managed environment. Create a virtual environment, then install the package that provides `AnthropicAWS`:

```bash
python3 -m venv .venv && source .venv/bin/activate
pip install -U "anthropic[aws]"
```

**Java: only one artifact is declared.** Gradle and Maven builds need two artifacts:

```kotlin
implementation("com.anthropic:anthropic-java:3.27.0")
implementation("com.anthropic:anthropic-java-aws:3.27.0")
```

With both present, use `AwsBackend` and its methods `.apiKey()`, `.awsAccessKey()`, `.awsSecretAccessKey()`, `.awsProfile()` and `.region()`.

**Ruby: settings were copied from Python.** Run `gem install anthropic aws-sdk-core` and create `Anthropic::AWSClient`. Rename `aws_secret_key` to `aws_secret_access_key`, which is the Ruby spelling of the secret-key option.

**TypeScript: the class name has the wrong case.** The package is `@anthropic-ai/aws-sdk`, added with `npm install @anthropic-ai/aws-sdk`. Its client is `AnthropicAws`, which differs from Python's `AnthropicAWS` in the last two letters.

**PHP: the AWS package was left out.** The full command is `composer require anthropic-ai/sdk aws/aws-sdk-php`, and the client class is `Anthropic\Aws\Client`.

**TypeScript or PHP: options are written in snake_case.** Both languages use the same camelCase set: `apiKey`, `awsAccessKey`, `awsSecretAccessKey`, `awsProfile` and `awsRegion`. Names that work in one of the two carry over unchanged to the other.